**Do we really need load tests if Inference hooks stays in shadow mode for now? I assumed nothing waits on us there.**

Some things do wait. With **Validate tool calls** on, a response that produces a tool call frame holds for its verdict in shadow mode as well. With file checks on, every checked upload holds for its verdict too. A slow AI security server can therefore delay users before you enforce anything. Under enforcement, your server's round trip is added to every governed request in the Claude Enterprise organization. Keep verdicts fast, and load-test the server before rolling Inference hooks out to a large organization.